`ANTHROPIC_ORGANIZATION_ID` and `ANTHROPIC_WORKSPACE_ID` carry the organization's ID and the workspace's ID for a workload that uses Workload Identity Federation with Idira Secure Workload Access (SWA). They are set together with `ANTHROPIC_FEDERATION_RULE_ID` (the federation rule's ID) and `ANTHROPIC_SERVICE_ACCOUNT_ID` (the Anthropic service account's ID). All four apply whether the Anthropic SDK reads the JWT-SVID identity token from a spiffe-helper file or gets it from a token provider function. The file setup alone has a fifth variable: `ANTHROPIC_IDENTITY_TOKEN_FILE`, with the value `/run/swa-agent/anthropic/token`.